A migration plan with a January 22, 2027 deadline is right for some platforms and unconfirmed for others. It fits workloads on the Claude API, on Claude Models on Google Cloud (Anthropic managed) and on Claude Platform on AWS, where a notice of November 23, 2026 fixed that retirement date. Workloads on Claude Models on Google Cloud (Google managed) or Amazon Bedrock need those platforms' own model tables, since partners run them and decide their schedules. The model being retired is Claude Opus 4.5, `claude-opus-4-5-20251101`.